Claude Managed Agents (beta), session threads included, supports twenty models. Grouped by family:

- Fable: `claude-fable-5-2`, `claude-fable-5-1`, `claude-fable-5`
- Mythos: `claude-mythos-5-2`, `claude-mythos-5-1`, `claude-mythos-5`, `claude-mythos-preview`
- Opus: `claude-opus-5-6`, `claude-opus-5-5`, `claude-opus-5`, `claude-opus-4-8`, `claude-opus-4-7`, `claude-opus-4-6`, `claude-opus-4-5-20251101`
- Sonnet: `claude-sonnet-5-6`, `claude-sonnet-5-5`, `claude-sonnet-5`, `claude-sonnet-4-6`
- Haiku: `claude-haiku-5-5`, `claude-haiku-4-5-20251001`

A session thread is where one agent of a multiagent session works. Two of the supported IDs carry a date suffix: `claude-opus-4-5-20251101` and `claude-haiku-4-5-20251001`.